Before a pilot, an e-learning company hands its developer four repository addresses: an SSH address, a video-asset repository built on Git LFS, a project renamed last month, and one nested inside a GitLab subgroup. Each runs into a limit of self-hosted Claude Managed Agents.

The server doesn't support SSH, and it doesn't support Git LFS. It refuses redirects, so the old URL of the renamed project fails and the current URL has to be used. A repository URL consists of one owner and one repository name, which rules out the repository in the GitLab subgroup.

Authentication needs a check as well. The Git host must accept the token as the password of HTTP Basic authentication, with `x-access-token` as the username. The host also has to be listed in `git.allowed_hostnames`, the setting that names the Git hosts a session's repositories can be on.